**The writing-speed note and time estimates on Claude Opus 5.6**

Every request to Claude Opus 5.6 carries a piece of text that the developer did not write. The Claude API adds a short note to the system prompt that gives the model its approximate writing speed. Claude Opus 5.6 draws on that figure when it makes rough estimates of how long something will take.

The note is always present. A request with no system prompt still delivers it to the model, and no request parameter disables it. Its text is not billed, but it does occupy space: it counts toward the context window and toward any task budget. Because the model can read the note, Claude Opus 5.6 might refer to its own speed in a reply or repeat the note, so an application that sees such text is looking at known behavior.

This affects how estimates should be read. When you give Claude Opus 5.6 a task, its estimate usually assumes that the model itself will carry out the work. Consider one of the model's new capabilities, writing code that builds 3D scenes, simulations, and animated explainers. If you assign it a simulation and it says how long the job will take, that number most likely describes the model's effort and not the schedule of a human team. The same reading applies when you use its ability to reason about how physical parts fit and work together and it estimates the time for that task.

Plans from Claude Opus 5.6 might also omit timelines and waiting periods, such as those in a rollout. To get a timeline, request one explicitly and state who will do the work.